The Cloudflare connector for Claude provides eight tools: `docs`, `search`, `execute`, `whoami`, `submit_feedback`, `workers_diagram`, `d1_studio` and `d1_raw`. The connector is listed in the Claude marketplace on claude.com, where it is described as a way to build websites and applications and manage a Cloudflare account, using the whole Cloudflare API from Claude.